**Writing a ticket for the network team: what must our reverse proxy allow for agent file uploads?**

*They manage the proxy in front of our self-hosted Claude Managed Agents server and want exact values.*

Give them four requirements for one route, `POST /v1/files`. That's the upload endpoint of the Files API, which is in preview on self-hosted servers and lets clients upload images and documents for an agent to read.

1. **Body size:** Accept request bodies of 500 MB.
2. **Request duration:** Let a request run for 50 minutes.
3. **Buffering:** Turn it off.
4. **Idle timeout:** Set it longer than 10 minutes. Exactly 10 minutes doesn't meet the requirement.

When they test the route, the upload needs `self-hosted-files-2026-12-09` in the `anthropic-beta` header. Without that beta, the server itself returns a `400` error.